**Q: My Claude Agent SDK agent starts in `dontAsk` and later switches to `plan` mode. Will my `canUseTool` callback get every call that plan mode normally sends it?**

Not necessarily. In sessions whose behavior changes on February 16, 2027, entering the `plan` permission mode from `dontAsk` mode means Claude Code can deny calls that would otherwise reach your `canUseTool` callback, the function that handles approvals.

For context, `dontAsk` denies calls that would show a permission prompt without calling the callback, while `plan` has Claude explore the codebase and produce a plan, sending calls such as `AskUserQuestion` to the callback. In the affected sessions, the mode you entered plan mode from can change the outcome for those calls.